Everything works again for a furniture maker's warehouse tools, and the incident is almost closed. One review question remains: what happened to the temporary credentials that the admin issued so the installer could run?

Those are setup tokens for the Claude Enterprise MCP tunnel, and removing them is part of the final step of switching to a certificate authority (CA) that setup added. An Owner (Owner or Primary Owner) opens the tunnel's page from **Organization settings > Tunnels** in claude.ai and, under **Setup tokens**, revokes each one obtained for this install, skipping any that are already revoked.

On Helm, also delete any `tunnel-setup` Secret:

```bash
kubectl -n mcp-tunnel delete secret tunnel-setup --ignore-not-found
```

Use the install's own name if it differs from `mcp-tunnel`. The Secret deletion is a Helm step; on Docker Compose, setup prompts for the token. Research preview tunnels must run release 3.0.0 or later.